**`settings` is stored all or nothing on refusal**

The `settings` object of a Claude Tag API request isn't applied in part when validation fails. If the API refuses any single value, none of the settings in that request are stored. Channel setup is not undone, though: a channel that the request set up stays set up. The rule covers Set Up Slack Channel, Update Slack Channel and Update Slack Workspace in this beta, which is available to Claude Enterprise organizations only.